**Must I send a test message to learn whether `disabled` thinking is accepted?**

*At startup my service fires a dummy prompt with thinking off at each Claude model, just to see which ones take it. Feels wasteful.*

A lookup in the Models API answers the same question without the dummy prompt. On October 5, 2026, Anthropic added `capabilities.thinking.types.disabled` to its responses. The field reported whether a model accepts `thinking: {type: "disabled"}`, the setting that turns thinking off.

```
GET /v1/models/{model_id}
```

That call covers one model. `GET /v1/models` returned the same field for each model in the list, which suits a startup check across several models.